**After a failed Claude Tag settings request, what can I assume about the state on the server?**

That depends on the failure. When the Claude Tag API (beta, Claude Enterprise organizations only) refuses any value in the `settings` object, it stores none of that request's settings, including the valid ones. One side effect survives: if the request set up a Slack channel, the channel stays set up.

A `409` conflict error is less definite. The API can return it when another change is made while your request runs, and it usually means that no setting was stored. Since "usually" isn't "always", read the channel or workspace after a `409` to see what it holds before you decide what to send next.